**Q: The compliance feed shows who changed a teammate's access on a Claude Code Security scan project, but how do I see what gave them the right to do it?**

Read the optional `access_via` field of the `claude_code_security_scan_project_member_updated` activity (Compliance API, `GET /v1/compliance/activities`). It says how the actor was authorized:

- `"owner"`: the scan project's owner.
- `"member"`: an individually added member.
- `"organization_share"`: the project is shared with the actor's organization.
- `"organization_admin"`: an administrator of the organization's security scanning.
- `"organization_capability"`: one of the organization's all-projects capabilities, such as "Manage all projects", which apply to every project in their workspace.
- `"unspecified"`.

The field is absent when no project relationship was involved and on events recorded before it was introduced.